**Your diff is clean, yet thinking is rejected**

An agent on `claude-sonnet-5-6` resends what appears to be the same `system`, `tools`, and `messages`, but the Claude API still treats earlier thinking as invalid. Perhaps an MCP server now offers different tools, or a linked image or document serves new content from its old URL. Your code may also have omitted a thinking block, reordered one, or restored one it had removed. Any of these can be behind an `input_transformations` entry, visible with the `thinking-binding-controls-2026-08-01` beta header, whose reason is `prefix_binding_mismatch`.